`client.beta().files().list(...)`, when scoped to a Managed Agents session in the Anthropic Java SDK, reports that session's files, including the output files its agent produced. The beta call does not always show those outputs right away. They can take a few seconds to be listed after the session goes idle, so a listing made at that exact moment may be incomplete.

```java
var page = client.beta().files().list(FileListParams.builder()
    .scopeId(session.id())
    .addBeta("managed-agents-2026-04-01")
    .build());
```